**We run a Claude Enterprise MCP tunnel on three Docker Compose hosts and are correcting the tunnel ID. Should I put new connect tokens on every host now?**

No. During the credentials stage, leave the added hosts (the ones other than the first host) alone. An added host stores its new connect token later, when a step of deploying the correct value calls for it.

Where the install's connect token already appears on the correct tunnel's page, no new token is needed, and you skip storing one. Otherwise, ask an Owner (Owner or Primary Owner) for a connect token from that page, reached through **Organization settings > Tunnels** in claude.ai. On the first host, it goes in `data/connect-token`.